A secondhand bicycle listing site sends sellers' photos to Claude, and its developer has been guessing each photo's cost from the file size in kilobytes. The guesses are unreliable.

On the Claude API, an image's cost in visual tokens comes from its pixel dimensions. In Python:

```python
import math

tokens = math.ceil(width / 28) * math.ceil(height / 28)
```

An 840x560 photo costs 30 × 20 = 600 visual tokens, and a 1000x1000 photo costs 36 × 36 = 1296.

Each model also has two caps. Claude 4.7 and later models allow 2576 px on the long edge and 4784 visual tokens, while all other models allow 1568 px and 1568 visual tokens. A photo over either cap is downscaled to the largest size that keeps its aspect ratio and fits both, so the count for a big upload should use those resized dimensions.